A digest of the last 24 hours of email, Slack, or calendar events is one job people hand to Claude on repeat. Others include a formatted weekly summary built from spreadsheets, Google Drive, or connected tools, regular tracking of competitors, topics, or industry news, periodic sorting and cleanup of a designated folder, and standup summaries or status updates drawn from project management tools. All of these are typical uses of scheduled tasks, the Claude Cowork feature on paid plans for recurring or on-demand work.